**When the only possible answer is a handle**

Amara's Model Context Protocol (MCP) server trains forecasting models for retailers, and there is no way to return the outcome inline. Some callers never say they can poll, and she has been sending them a vague "try again" text.

The MCP Tasks extension in SEP-2663 (created 2026-04-27) prescribes the response. If a server cannot service a request without returning `CreateTaskResult` (a pollable task handle) and the client did not declare the extension, it MUST return error `-32021`, Missing Required Client Capability, and indicate the required extension:

```json
{
  "jsonrpc": "2.0",
  "id": 1,
  "error": {
    "code": -32021,
    "message": "Missing required client capability",
    "data": {
      "requiredCapabilities": {
        "extensions": {
          "io.modelcontextprotocol/tasks": {}
        }
      }
    }
  }
}
```

The message text is non-normative, so Amara can word it herself. SEP-2663 is a historical record; the current MCP specification is authoritative.